**Q: When is Claude Haiku 5.5 the right call for a support chatbot?**

Try it when replies remain too slow after you have already lowered the effort level, and the delay comes from retrieval-augmented generation (RAG), tool use or long prompts. Picture an insurance bot that retrieves coverage information, calls a quote generation tool and carries a lengthy prompt. If reduced effort hasn't made it quick enough, Claude Haiku 5.5 is the model to test.

Claude Haiku 5.5 is fastest at `low` effort, a level that suits chat and short tool tasks. It isn't the suggested starting point, though. That is Claude Opus 5.6, which balances cost, accuracy and response time.